**`is_error` and `content` in a failed memory command**

`is_error` marks a tool result as a failure. When a command of Claude's memory tool cannot be completed, your application sets this field to `true` on the `tool_result` block and writes the error message into `content`:

```json
{
  "type": "tool_result",
  "tool_use_id": "toolu_01C4D5E6F7G8H9I0J1K2L3M4",
  "content": "Error: The path /memories/notes.txt does not exist",
  "is_error": true
}
```

Here the application, which runs all memory file operations client-side, is reporting to Claude that the requested file is missing.